**Lecture notes: where the SDK languages agree and where they part**

Topic: passing credentials to the SDK client for Claude Models on Google Cloud (Anthropic managed). Two options can be set when the client is created. A *token provider* is a function or token source that returns an access token. A *Google credentials object* is handed to the client directly.

| Language | Token provider | Google credentials object |
| --- | --- | --- |
| Python | `token_provider` | `credentials` |
| TypeScript | `bearerTokenProvider` | `googleAuth` |
| Java | `.bearerTokenSupplier()` | `.googleCredentials()` |
| PHP | `tokenProvider` | `googleCredentials` |
| C# | `GoogleCloudClientOptions.TokenProvider` | `GoogleCloudClientOptions.GoogleCredential` |
| Rust | `Auth::token_provider()` | `.auth(credentials)` |
| Go | `TokenSource` | not available |

Ruby calls its credentials object option `google_credentials`.

**The general rule.** The client requests a token from the provider for every request it sends. Whoever writes the provider is responsible for caching the token and refreshing it.

**Go departs twice.** Its token provider is an `oauth2.TokenSource`, and the Go client keeps the token cached until that token expires. Go also has no way to accept a Google credentials object, so code ported from another language has to use `TokenSource` or rely on Application Default Credentials (ADC).

**Java has its own entry point.** `GoogleCloudBackend.fromEnv()` reads ADC along with the environment variables for the project, location, workspace ID and base URL. Those include `ANTHROPIC_GOOGLE_CLOUD_PROJECT`, `ANTHROPIC_GOOGLE_CLOUD_LOCATION`, `ANTHROPIC_GOOGLE_CLOUD_WORKSPACE_ID` and `ANTHROPIC_GOOGLE_CLOUD_BASE_URL`.

**Check your understanding.** A PHP provider fetches a fresh token whenever it is called, and the service sends 50 requests. The client asks for a token on each one, so the fetch runs for all 50.